**Why would Amazon S3 itself need permission on my new key?**

*First time doing this. I'm replacing the KMS key on the S3 bucket we use as customer-owned storage for Enterprise Frontier Safeguards, with roles from our own tooling. The roles can use the key now. Does the key policy need anything more?*

Yes, one more permission. The new key's policy has to let Amazon S3 call `kms:GenerateDataKey`. The reason is S3 Inventory, which needs that permission in order to deliver its daily reports.

You have a model to copy: the key policy in your setup file from Anthropic already grants this, so mirror it on the new key. In the key-change procedure for Enterprise Frontier Safeguards (beta), make this edit before you set the bucket's default encryption to the new key.